**Decision Guide: Adding, Updating or Deleting a Claude Tag Bundle Credential**

Claude Tag attaches a Bundle's credentials to requests made by sessions that use the Bundle. Anthropic's beta organization API changes them through three requests:

```
POST   /v1/organizations/claude_tag/bundles/{bundle_id}/credentials
POST   /v1/organizations/claude_tag/bundles/{bundle_id}/credentials/{credential_id}
DELETE /v1/organizations/claude_tag/bundles/{bundle_id}/credentials/{credential_id}
```

**Sessions need to reach a service.** Use the first request, Create Bundle Credential. The credential's hosts and paths become reachable with any HTTP method. Where the environment is Anthropic-hosted, Claude's fetch tool is not covered, and neither are API requests and Git operations on GitHub.

**An existing credential needs a change.** Look at `read_only` first. When it is true, the change is made in claude.ai. Otherwise, use the second request, Update Bundle Credential, which preserves the credential's identifier and leaves omitted fields alone.

**The change widens what the credential matches or touches `auth`.** Include the secret. It is required whenever the credential would match requests that it did not match before, and whenever a setting in `auth` changes.

**One field of an update was refused.** Nothing from that request was stored, so the other intended changes need to be sent again with the correction.

**The access should end.** Use the third request, Delete Bundle Credential, which removes the credential and the access to hosts that came with it. Allow about a minute for Claude Tag to stop sending it. A deletion is permanent, and it does not revoke the secret at the service, so revocation is a separate matter there.